**`not_evaluated` and its neighbors in the `descriptive` rating**

`not_evaluated` is a Security posture `status` in the Claude Compliance API meaning that a setting could not be read: either the control's own setting or another one that decides whether the control applies. Any kind of control can have it. It is rated `descriptive` and appears as Descriptive on the Security posture page. The same rating and label go to `not_applicable`, used when the control does not apply to the organization, and to the status `descriptive`, used for an information-only control that is reported and not rated.